**Q: I added the complainant's interview notes, so the claude-for-legal investigation skill will tick that item off the checklist for me, right?**

Not on its own. The internal-investigation skill in Anthropic's employment-legal plugin keeps a sources checklist, a list of the interviews and records to gather for the investigation type, and "Complainant interview" is one item on the HR version. When added data corresponds to a checklist item, the skill tells Claude to ask the attorney whether to mark it complete or in-progress. It expressly says not to auto-mark anything complete. The stated reason is that the attorney decides when a source is adequately covered, so expect a question after adding the notes.